Marisa runs operations at a regional bakery chain. She does much of her planning in conversations with Claude, and she often reaches a point where words stop being enough and she wants to see a process drawn out while she is still working on it. A colleague points her to tldraw, which is listed on the Claude marketplace at claude.com/marketplace/plugins/tldraw. Its tagline reads "Let Claude sketch, draw, and diagram with you." That matches her problem, since the listing says that tldraw and Claude together let people draw and diagram while they work. To set it up, Marisa goes to that address and selects the "Add to Claude" link on the page, which opens in a new tab.